**Q: I administer Claude Code for our company and need plugin cost and usage across all our machines. Do I have to stand up a telemetry pipeline?**

Not necessarily. An organization's Claude Code administrator has two sources for fleet-wide plugin measurement:

* **OpenTelemetry events.** Claude Code exports them to your own backend, but only after you configure an exporter.
* **The Analytics API.** It is served from Anthropic's records, so no exporter is needed. On the Enterprise plan, it tells you which plugins your organization installs and invokes.

If you already run a telemetry backend, configuring the exporter puts the events there. If you're on Enterprise and want install and invocation counts without that setup, query the Analytics API.